**Q: I just started using the Claude app and noticed something called Projects. How is that different from opening a regular chat?**

A project in Claude is a self-contained environment that has its own chat histories, its own knowledge base and its own customized settings. The knowledge base holds documents you upload for Claude to reference, and the settings include instructions that shape how Claude responds. Related conversations live together inside the project. You might set one up for a professional task such as a product launch, for a personal goal such as a household budget, or for work shared with a team (sharing requires a Team or Enterprise plan). Projects help you organize information, generate ideas and streamline ongoing work.